A developer who wants the binding rules for how a Model Context Protocol (MCP) server asks a client for more input should read the current MCP specification together with its changelog. The proposal that laid out the accepted design is kept only as a historical record, and protocol changes made after it was finalized are missing from it. That proposal dates from 2026-02-03, belongs to the Standards Track, carries the status Final, and is numbered SEP-2322 under the title "Multi Round-Trip Requests" (MRTR).